**Do environments count toward the creation cap, or only sessions?** *Writing a provisioning script for Claude Managed Agents that sets up agents and environments for each new customer. I figured setup resources were exempt.*

They aren't exempt. In Claude Managed Agents, currently in beta, agents, sessions and environments are all named as examples of create endpoints, and create endpoints are limited to 300 requests per minute for each organization. A request that creates an environment or an agent is therefore subject to that limit, just as a request that creates a session is. Pace the script with your live session traffic in mind, since the limit is organization-wide. Calls that check the results, such as retrieve and list, fall under the read limit of 1,200 requests per minute. Organization-level spend limits and usage-tier rate limits also apply.